**Q: My plant manager asked how we're supposed to judge whether the overnight pulse is worth having. What does the skill say it's measured on?**

The `morning-plant-pulse` chain in the Claude for Manufacturing plugin names two metrics: OEE visibility and supervisor hours. Both are owned by the `daily-production-report` skill, the second member of the chain, rather than by `morning-plant-pulse`. According to the skill, the scheduled delivery is what earns the supervisor hours, because the report exists before anyone builds it by hand. The skill says a supervisor otherwise spends sixty to ninety minutes assembling the page from the same four or five exports. The plugin does not schedule itself, though; the host provides the trigger.